**`--plugin-url` and git checkouts for sharing a Claude Code plugin**

`--plugin-url` is a flag that people pass when starting Claude Code from their shell, pointed at a `.zip` of a plugin that the author attached to a release. It is one of two options when the plugin is in a git repository and is shared without a marketplace, the JSON catalog used for installing plugins by name. The other option is to clone the repository and load the checkout. To get the author's next version, people pull or download again.